The `ANTHROPIC_PROFILE` variable selects a stored profile for the Anthropic CLI (`ant`) but is weaker than three other variables. If `ANTHROPIC_API_KEY`, `ANTHROPIC_AUTH_TOKEN` or `ANTHROPIC_BASE_URL` is set, it still takes effect. The flag form behaves differently: from `ant` 2.17.0, `--profile <name>` makes a request ignore all three. That override is unavailable for `ant beta:worker`, which ignores the `--profile` flag.